**Q: Just came back from the Verification Portal to the Console. What am I supposed to check before touching storage?**

Confirm that the organization has access to Enterprise Frontier Safeguards (EFS), which is step 2 of the setup for offering it to customers on Claude Platform. First select the organization that carries your customers' traffic in the Claude Console. Then go to the Programs page at platform.claude.com/settings/programs and look at **Enterprise Frontier Safeguards**. A **Configure** button there signals that access is in place. When you don't see it, wait a few minutes and reload. If **Configure** still hasn't appeared after that, your organization may fall under one of the cases that need another step, so check those before continuing.